# Lookup table: who can end an IP allowlist block?

When IP allowlisting (beta) blocks someone from a Claude Platform or Claude Enterprise organization, the fix depends on the person's role and on which networks are within reach. The rows below run from the first thing to try to the last. In Claude Enterprise, admins can't edit the list, so "list editor" means an owner or primary owner; in Claude Platform it means an admin or owner.

| Situation | Who acts | Action |
|---|---|---|
| A listed network, such as the office or VPN, is available | The blocked person | Connect to it and click **Try again**, or reload the page if that button is missing |
| A colleague who is a list editor is on a listed network | That colleague | Add the blocked person's address |
| The blocked person is a list editor, and the any-address checkbox is selected | The blocked person | Click **Open IP allowlist** or go to the settings page, then click **Add it** or turn the allowlist off |
| No list editor can reach the settings page | Anthropic support | Turns off the allowlist when asked at support.claude.com |

The checkbox in the third row is **Allow admins to access this settings page from any IP address** in the Claude Console and **Allow owners to access this settings page from any IP address** in claude.ai. Without it, a list editor on a blocked address can't open the page.

**Add it** puts the editor's current address on the list. Neither that nor switching the allowlist off counts until the editor clicks **Save** and confirms, and access may take up to 15 minutes to come back.